**One edit, two different kinds of host**

A veterinary clinic group lets its staff ask Claude about appointment slots held in an internal system. One engineer runs the connection on a Kubernetes cluster, and a colleague runs another on a single Docker host. Both need to push out an edited setting during opening hours, and tearing everything down to reinstall seems heavy-handed.

For an MCP tunnel in Claude Enterprise, this job is called applying a change. It deploys edited values or config files to a tunnel stack that is already running, and its aim is to interrupt as few calls as possible.

Four deployment methods are covered. With Helm or `kubectl apply` (Kustomize included), the edits go in `values.yaml`. With Argo CD, they go in the Application's values. With Docker Compose, they go in the files under `config/`. Each engineer follows the steps for the tool that their own install uses.